SEP-1699, the Model Context Protocol proposal on server-side disconnects created on 2025-10-22, describes how a client reacts when a server ends a server-sent events (SSE) stream on the Streamable HTTP transport. The client treats the disconnection the same way it treats a network failure, and it attempts to reconnect. SEP-1699 preserves the design as it was accepted at Final status, while the current MCP specification and changelog state the authoritative requirements.